A platform lead is wrapping an inventory system that offers about forty actions. One teammate wants a separate tool for each action, another wants something more compact, and she needs a rule of thumb to settle it.

The `build-mcp-server` skill in the `mcp-server-dev` plugin gives one in its tool-design reference, based on how many tools an MCP server exposes. With 1–15 tools, one tool per action is the sweet spot. A server with 15–30 tools is still workable, but it should be audited for near-duplicates that could merge. At 30+ tools, the advice is to switch to search + execute, optionally promoting the top 3–5 to dedicated tools. The reference's reason is that every tool schema costs Claude tokens on every turn.

Forty actions fall in the last band, so she chooses search + execute and gives the team's four most-used actions their own tools.